**Monday showed a mismatch, Tuesday's call failed, Wednesday shows it again. Act now or wait another day?**

Act on Wednesday. In the Compliance API's Security posture daily check, a Look into verdict (one of three, beside Match and Expected) is acted on when the next run that reads the organization shows it again. Tuesday did not read the organization, so it neither counts nor restarts the wait.

There are exceptions. When a `completed` attestation created after your first run meets a `null` `attestation` and `status` `failed` with a `current_value` on the first run that compares it, act at once. When your store lacks an activity, either for an attestation that the response shows or for a Failed attestation, follow the placeholder rules, which store a stand-in record, instead of this wait.